During a scheduled check, a platform finds one zero data retention (ZDR) customer whose status slid back after being approved, and another whose status looks fine while the retention feature hasn't switched on. Both lose ZDR. The first shows `pending` in `programs.efs.status` after it was `active`. The second shows `active` with `data_retention_exemption` sitting at `inactive` for longer than a few minutes, and this customer's eligibility mark has to stay, since taking it off would end their approval for Enterprise Frontier Safeguards (EFS).